"Claude feels more true to how a business person would respond" is one executive's judgment of what happens on uploading a document to ChatGPT versus Claude, with no model versions specified. The remark appears in an Anthropic customer case study about a company that works with several AI models yet keeps choosing Claude as its strategic thought partner. The speaker is Taylor Malmsheimer, COO of Section.